**Getting the output from a finished Claude batch in PHP**

*My Message Batch shows `processingStatus` as `'ended'`. What do I call to get at the individual responses?*

Pass the batch ID to `resultsStream()` and loop over it with `foreach`. In the Claude API PHP SDK, each iteration gives you one result entry from the Message Batch:

```php
foreach ($client->messages->batches->resultsStream($batch->id) as $entry) {
    echo $entry->customID, ': ', $entry->result->type, "\n";
}
```

Here `$batch` is the object returned by `$client->messages->batches->create()`. On each `$entry`, `customID` is the identifier you gave the original request, and `result` holds the outcome. The loop above prints the identifier next to the outcome type, such as `'succeeded'` or `'errored'`, for every entry it reads.